Third-party platform deployment of Claude for M365 (Claude for Excel, PowerPoint, Word, and Outlook) routes requests through Amazon Bedrock, Google Cloud Vertex AI, Microsoft Foundry, or an LLM gateway. In this mode, usage and spend are tracked through the cloud provider's billing console and the gateway's logging. The Claude Enterprise Analytics API and the CSV exports from the admin console's usage analytics dashboard apply to the other mode, in which users sign in with their Claude accounts directly.